The `ncr-writeup` skill belongs to Anthropic's Claude for Manufacturing plugin, published in the anthropics/claude-plugins-official GitHub repository. It writes the nonconformance report (NCR). The report records what was found and measured, and the specific requirement it violates, cited to its document and to a locator inside that document. It also states how many parts are actually suspect and why that scope was chosen rather than a narrower one, and where every one of those parts physically is across all five locations.